**Q: Is the feature where a cheap model consults a smarter one limited to Anthropic's own API? We're choosing between clouds.**

You mean the advisor tool, which lets a faster, lower-cost executor model get guidance from a higher-intelligence advisor model mid-generation. It is offered in three places, in beta on each:

- the Claude API
- Claude Platform on AWS
- Claude Models on Google Cloud (Anthropic managed)

Model coverage isn't identical across them. For example, the Claude API supports the tool with Claude Mythos models, whereas Claude Platform on AWS lists none. On the Messages API, the required beta header is `advisor-tool-2026-03-01`.